Marta runs a small bakery and reorders flour through a supplier's website. She would like an AI assistant to handle that chore in her browser, but the site asks for a sign-in, and she doesn't want the assistant reading her password.

Anthropic announced an answer to this on July 16, 2026: a beta integration between Claude and 1Password. On Mac, it lets Claude use logins stored in 1Password to finish browser tasks that need a sign-in, and Claude does so without seeing the password. If Marta keeps the supplier login in 1Password and works on a Mac, Claude can get past the sign-in page while the password itself stays hidden from it. The July 16, 2026 announcement labeled the feature a beta.